**Glossary: four names you may meet in Claude Platform payloads**

**`compaction`** (Messages API, beta). The name covers both a request parameter and a block. On September 14, 2026, the Claude API added on-demand compaction behind the `compact-2026-09-04` header. A request with the top-level `compaction` parameter gets back a signed `compaction` block that summarizes the messages it sent. Subsequent requests lead with that block and drop the messages it replaces. The timing is the developer's choice, and the request can run in the background.

**`evaluation`** (Claude Managed Agents). This field appears beside `evaluated_permission` on `agent.tool_use` and `agent.mcp_tool_use` events and reports how a tool call was evaluated. It arrived on September 10, 2026 with the `auto` permission policy, under which the server examines each agent or MCP tool call and runs it, denies it, or pauses for your approval.

**`mcp_tool_listing`** (Messages API, beta). A response uses this block to record the tool list fetched from an MCP server, and returning the block on a later request pins that list. It was introduced on September 22, 2026, when a `tool_addition` block in a mid-conversation system message became able to define an MCP toolset. That needs two headers together: `inline-tools-2026-09-15` and the MCP connector's `mcp-client-2026-09-15`.

**`thinking_mismatch_allowed`** (Messages API, beta). This became the second entry type in `input_transformations` on September 14, 2026, under the `thinking-binding-controls-2026-08-01` header. An entry identifies a thinking block that failed the prefix check yet went to the model unchanged, because the API didn't enforce the check on that request. Log the entries to locate edits to `system`, `tools`, or earlier messages, and only then enforce the check with `prefix_mismatch_behavior`.